A bank's customer service assistant sends the same long list of tools to the Claude API on every request: balances, transfers, card replacement, branch hours and others. The list rarely changes, traffic runs to thousands of requests, and the developer is tired of paying full price for identical text each time.

Prompt caching is the right choice on Claude Platform when a tool list is large but fixed. The developer caches the stable tool definitions once. Later requests reuse that cached prefix, the unchanged opening portion of the prompt, and it can be reused across thousands of requests at a lower cost.

Stability is the condition that matters, and the bank's list meets it. Prompt caching lowers what the definitions cost on subsequent requests, but they still take up the same number of tokens in the context window.